**Q: I assumed anyone with an Anthropic API key could read their org's RBAC roles over the API. Is that not right?**

It isn't. The RBAC Roles API, the part of the Claude API that deals with an organization's RBAC Roles, is available to Claude Enterprise organizations only. Having an API key doesn't by itself give you access, because the organization has to be a Claude Enterprise organization.

The limit covers the RBAC Roles API as a whole, including the Get RBAC Role endpoint (`GET /v1/organizations/rbac_roles/{rbac_role_id}`), which fetches one role by ID. Before building a script or integration around it, confirm that you are working with a Claude Enterprise organization.